**An error with no matching reply request in the logs**

A product manager's long Claude Desktop conversation stops with `Prompt is too long`. Yusuf, who runs the LLM gateway, searches its logs for the request for Claude's reply and finds none. He also knows that the provider would have accepted a request of that size.

The model in use is a routing alias that the session doesn't recognize, with no `behavesAs` in its `inferenceModels` entry. On such an ID, a session compacts near 200K tokens by sending a request for a summary of the conversation. If that summary request fails, the turn stops with `Prompt is too long`, and the session doesn't send the request for Claude's reply to the gateway, even when the provider would accept it.

If the model behind the alias accepts 1M-token requests, Yusuf should declare the 1M context window for it.